**Signing limit on workload authorization grants**

A workload authorization grant is a short-lived JWT that Anthropic signs so that an agent in Claude Managed Agents can obtain an access token for an MCP server. The feature is in beta and available by request. Anthropic limits how many of these grants it signs for an organization each minute. When the organization exceeds the limit, calls that need a new token fail until the next minute.